**Q: When I drag my meeting window around, the shared screen in my Zoom Custom UI app leaves a stale image behind. Why, and is there a fix?**

That matches the "ghost frame" or "stale composition" artifact, and `HandleWindowsMoveMsg()` exists to address it. In the Zoom Meeting SDK for Windows, the Direct3D swap chain's presentation is tied to the window's screen position through DWM (Desktop Window Manager) composition. When your parent window moves, the SDK's child HWND moves with it automatically, but the swap chain may not update its DWM surface coordinates immediately. According to the Zoom plugin for Claude, `HandleWindowsMoveMsg()`, a method on `ICustomizedShareRender`, tells the SDK to force a re-present at the new coordinates.